**Check what a PR comment can set off before letting Claude reply**

In some repositories a pull request comment starts real work: Atlantis, Terraform Cloud and custom GitHub Actions listening for `issue_comment` events all react to comments. Claude can post review-thread replies on your behalf, under your GitHub username and carrying a Claude Code label so reviewers know the agent wrote them, and those replies can fire such workflows. The Claude Code feature that posts them is auto-fix. Audit the automation first, and think about leaving auto-fix off where comments can deploy infrastructure or launch privileged operations.